Webinars and podcasts are the two owned channels that the Channel Selection Guide in the campaign-plan skill of Anthropic's marketing plugin rates as high effort. Webinars are best for education, lead generation and product demos, and their typical metrics are registrations, attendance and pipeline. Podcasts are best for thought leadership and brand awareness, and their typical metrics are downloads and subscriber growth.